After a merger, a database administrator named Tunde looks after three systems: sales data in Snowflake, an inventory application on Oracle, and finance records in SAP HANA. Before he recommends a tool that lets Claude query company data, he has to check that it reaches all three.

The Blaze SQL plugin's listing in the Claude marketplace names each of them. It says BlazeSQL connects to Snowflake, BigQuery, Redshift, Microsoft SQL Server, Azure SQL Database, PostgreSQL, MySQL, AWS Athena, MariaDB, SQL Anywhere, Databricks, ClickHouse, Oracle and SAP HANA, fourteen systems in that list. The listing's summary line adds two names that the longer list omits: Microsoft Fabric and Azure Synapse. Tunde therefore finds Snowflake, Oracle and SAP HANA in the main list, and a colleague on Fabric or Synapse would find those platforms in the summary line.